Era detection lets a Model Context Protocol (MCP) Streamable HTTP client find out which kind of server it has reached under revision 2026-07-28. It applies to clients that support both modern versions, which use per-request metadata, and a legacy version that needs an `initialize` handshake. Such a client MAY attempt a modern request first. On `400 Bad Request`, it SHOULD inspect the response body before falling back, because modern servers also return `400` for `UnsupportedProtocolVersionError`, `MissingRequiredClientCapabilityError` and header-validation failures.